An operator who halts a Claude Managed Agents (beta) session while the agent is still drafting, before any grader has looked at the work, receives an evaluation end event anyway. The condition is that an outcome, a task scored against a rubric, is active when the `user.interrupt` arrives, and the start of grading is not required. The exception is a session paused at its session budget, which accepts the interrupt but ignores it. Otherwise the stream shows `span.outcome_evaluation_end` with `result: "interrupted"`.